Meetings of the MCP Financial Services Interest Group (FSIG) serve as an open industry forum with three purposes. Participants share common problems, they exchange experience with existing Model Context Protocol (MCP) capabilities, and they get help finding relevant Working Groups and opportunities to contribute. The meetings are initially held monthly and run for up to 60 minutes.